Time that a Claude Managed Agents session spends `idle`, waiting on the developer's next message or a tool confirmation, isn't charged as runtime, and neither is time spent `rescheduling` or `terminated`. The meter advances only in the `running` status, with millisecond precision, at $0.08 USD for each session-hour. A session that is `running` for 30 minutes and `idle` for two hours owes $0.04 USD for time. Anthropic calls this charge session runtime; Amazon Bedrock sessions are billed by AWS under other terms.